**Q: After opening a Claude Managed Agents event stream in Python I'm missing tool calls that happened earlier. Doesn't the stream replay them? Async tools are enabled.**

A stream sends only new events, so earlier ones come from the history. Open the stream first, then list the history, keeping events that have `processed_at`. Record every existing result from that history before handling anything, so answered calls are skipped. Then process history and stream as one sequence, ignoring event IDs you've already seen.

```python
import itertools

with client.beta.sessions.events.stream(session.id) as stream:
    history = [e for e in client.beta.sessions.events.list(session.id) if e.processed_at]
    for event in history:
        note_result(event)  # yours: records calls that have a result
    for event in itertools.chain(history, stream):
        if event.id in seen:
            continue
        seen.add(event.id)
        if handle(event):  # yours: True when the turn is over
            break
```